Kenji, a platform engineer at a game studio, wants the work Claude does for the build team's Slack channel to run on machines that the studio hosts itself. He needs to know where that choice goes and what it accepts.

The answer is `settings.environment_id`, a string on the `anthropic_beta_claude_tag_slack_channel` resource of the Anthropic Terraform provider (public beta). The resource manages a Slack channel set up for Claude Tag, and this attribute names the environment that Claude's sessions run in. It takes one of two identifiers. The first is an active environment of the organization, starting with `env_`. The second is a self-hosted runner pool of the organization that every member may use, starting with `ccpool_`. Kenji supplies the second kind.

Null clears the value, as does omitting it. The API refuses to clear an `environment_id` that names a restricted runner pool; the apply then fails and changes nothing.